A server author keeps a lookup table of what each client announced when it first connected: its version, its name, what it supports. Whenever traffic lands on a different instance, the table is empty.

SEP-2575, "Make MCP Stateless" (created 2025-06-18, status Final), addresses this in the Model Context Protocol (MCP) by removing the initialization handshake and placing several values it used to negotiate into each request's `_meta` (metadata) fields:

- `protocolVersion`
- `clientInfo`
- `roots`
- `logLevel`
- `clientCapabilities`

They sit under the `io.modelcontextprotocol/` namespace, for example `io.modelcontextprotocol/clientInfo`. This placement follows the specification's allowance for "purpose-specific metadata" reserved by definitions in the schema. The author reads these values from the incoming request instead of stored session state. A later change, PR #3002, made `io.modelcontextprotocol/clientInfo` optional, so it may be absent; the current specification is authoritative.